**Archive Federation Rule: the 200 response**

Archive Federation Rule in the Claude API answers a successful call with HTTP 200 and the `FederationRule` object. This excerpt shows its type, its ID and the archive fields:

```json
{
  "id": "fdrl_01SDCCSbTxrXDpWc1phhtcfK",
  "archived_at": "2019-12-27T18:11:19.117Z",
  "archived_by_actor_id": "archived_by_actor_id",
  "name": "prod-deploy-pipeline",
  "type": "federation_rule"
}
```

The full object also includes `description`, `issuer_id`, `issuer_name`, `oauth_scope`, `token_lifetime_seconds`, `applies_to_all_workspaces`, `attributes`, `match` and `target`, among other fields.